**`npm did not load the script that saves it` (Claude Code plugins from npm)**

The message `npm did not load the script that saves it` appears in Claude Code for a plugin that comes from npm. Its fix has two parts. Use npm 7 or later, running on Node.js. Then check whether a script wraps npm on your machine. If one does, edit that wrapper script so that it passes on the `NODE_OPTIONS` value that it receives.